Claude Opus 4.7 in Claude Code is best treated, in Anthropic's recommendation, like a capable engineer who is being delegated a task rather than a pair programmer guided line by line. In practice this means specifying the task in the first turn, with the intent, constraints, acceptance criteria and relevant file locations included. Anthropic's April 16, 2026 article warns that ambiguous prompts conveyed progressively across many turns tend to reduce token efficiency and, sometimes, overall quality.